**I only fixed a typo in a tool description. Surely that's too small to break thinking blocks?**

One word of a tool description is enough. On Claude models with preserved thinking, such as Claude Opus 5.6, the prefix check compares `system`, `tools`, and earlier messages with what each thinking block's `signature` recorded, and your fix changed `tools`.

Message edits count too. Changing, inserting, moving, or deleting an earlier message is a change, whatever that message's role. Editing text that comes before a thinking block inside the block's own message also counts. To avoid this, build `tools` once for each conversation and keep sending that same copy.